**We keep our request definitions in YAML. Must I convert them to JSON before sending them to the Claude API from a shell?**

Not if you use `ant`, Anthropic's command-line tool for the Claude API. With `curl` you write the JSON body by hand. `ant` builds the body for you, either from YAML that arrives on stdin or from typed flags. It takes files as input too, in YAML or in JSON, so both formats remain usable.

For a short request, flags are enough:

```bash
ant messages create \
  --model claude-opus-5-6 \
  --max-tokens 1024 \
  --message '{role: user, content: "Summarize YAML in one line"}'
```

From these flags `ant` assembles the Messages API request body, and you never type the JSON yourself.